Version-control sync through the Claude Tag API (beta, Claude Enterprise organizations only) carries two risks in Slack: it can end Claude's running sessions, or let Claude answer where it didn't before. Look for these changes ahead of a run:

* A changed guest policy, the setting for what Claude does while a Slack guest is present, can end running sessions.
* A cleared stored `false` can turn Claude on.
* A cleared guest policy of `restrict` can let Claude answer while a guest is in the channel.